# Style sheet: naming and branding an OAuth app for Linked billing

With Linked billing (beta), a customer approves your app so that their own Claude organization pays for the Claude usage in your product. The name that you enter in the Claude Console is shown at that approval. The examples use a fictional product, Fernway Tutor.

## Name

Open with the product's name, following the pattern of "Example Analytics for Claude".

| Candidate | Verdict |
|---|---|
| Fernway Tutor for Claude | Follows the pattern |
| Claude Tutor by Fernway | Not allowed: begins with "Claude" |
| Anthropic Tutor | Not allowed: begins with "Anthropic" |
| Fernway Official Claude Tutor | Not allowed: "official" sits next to "Claude" |

Opening with a look-alike of either word is also barred, and "official" can't sit beside "Anthropic" either.

## Logo

The file must be square, in PNG or JPEG format, between 256 and 2,048 pixels on a side, and no bigger than 2 MB. A 512 × 512 PNG of 300 KB meets all four limits. A 128 × 128 icon is too small, a 1,200 × 630 banner isn't square, and an SVG is the wrong format. Upload only the final version, since a logo saves the moment it is uploaded. An app without a logo is shown to customers by its initials.

## Homepage

Enter it on the **Appearance** tab and click **Save changes**. Unlike the logo, it needs that click.

## Who can link while you polish

Every new app begins in testing. Until it is published and live, only people on its **Test users** list can link it.